**`group_by=["organization_id"]` on the cost endpoint in Python**

`group_by=["organization_id"]`, passed to `client.beta.organization.analytics.cost.list` in the Anthropic Python SDK, makes the beta Usage and Cost Analytics API return separate cost rows for each child organization. It works only with a `read:analytics` key created at the parent organization level. This call covers October 2026:

```python
client = anthropic.Anthropic()

rows = client.beta.organization.analytics.cost.list(
    starting_at="2026-10-01T00:00:00Z",
    ending_at="2026-11-01T00:00:00Z",
    group_by=["organization_id"],
    limit=100,
)

for row in rows:
    print(f"{row.group.organization_id}: {row.cost.amount} cents")
```

`row.group.organization_id` identifies the child, and `row.cost.amount` is in cents. Children with HIPAA readiness enabled are silently omitted.